**Finding connection details in a Zoom RTMS webhook**

An app that prefers not to generate its own auth signature for a Zoom RTMS stream can use the pre-computed one that the webhook payload supplies in `signature`. The signature needs the meeting's unique identifier, which is found in `meeting_uuid`. The address of the WebSocket signaling server sits in `server_urls`, and the value that uniquely identifies the stream sits in `rtms_stream_id`. These meanings come from the payload fields table in the RTMS webhooks reference of the Zoom plugin for Claude.